Picture a folder of supplier price lists that must become one table. A fast agent, for example on Claude Haiku 5.5, turns each list into its own JSON file. A second agent compares every JSON file with the original list. The coordinating agent then applies the corrections and saves the finished table in `/mnt/session/outputs/`, giving each agent explicit read and write paths along the way, since their conversations are separate. Extractor, verifier and lead together form a multiagent session in Claude Managed Agents (beta).